**Decision guide: should a workflow run review every item?**

A dynamic workflow run in Claude Managed Agents (beta) is a job that an agent writes as a workflow and spreads across other agents. The agent's system prompt can ask for a second look, meaning that another agent reviews each item's result. Four questions settle whether to ask for it.

**Is a miss costly?** Add the review when the user stresses accuracy or completeness, or when the job is a review, an audit or research. A contract-review agent would use this wording:

```text
In a run, use one agent per contract. Then have a second agent review every contract, not only the flagged ones, and look for what the first one missed. Anything that fails review is redone and reviewed again.
```

Parallel reading followed by a combining step delivers speed and coverage. Higher quality comes from reviewing every item.

**Does the user want the job cheap or fast?** Skip the review. It costs roughly one additional agent for each item.

**Could the agent count pass 1,000?** A run is limited to 1,000 agents. At one reader and one reviewer per contract, 600 contracts would need about 1,200 agents before any rework. In that case, tell the agent to give each of the run's agents several contracts.

**Is this a run over many items at all?** The pattern covers the items of a run and nothing else. An agent that answers questions one at a time, such as a tutoring solver, a support agent or Q&A over documents, still works out each answer itself, without added checkers, however strongly accuracy is stressed. If the user explicitly asks for a checker there, build it.